**Q: I'm new to Zoom's Video SDK on Linux and a callback just handed me an `AudioRawData*`. What's inside it, and how do I read it?**

`AudioRawData` is the SDK's raw audio interface, as described in the Linux API reference of the Zoom plugin for Claude (`anthropics/knowledge-work-plugins`). `GetBuffer()` returns a 16-bit PCM buffer, and `GetBufferLen()` gives that buffer's length in bytes. `GetSampleRate()` reports the sample rate in Hz. `GetChannelNum()` returns the channel count, where 1 means mono and 2 means stereo. `GetTimeStamp()` returns an `unsigned long long` timestamp.

```cpp
class AudioRawData {
public:
    virtual char* GetBuffer() = 0;           // PCM 16-bit buffer
    virtual unsigned int GetBufferLen() = 0; // Buffer length in bytes
    virtual unsigned int GetSampleRate() = 0;// Sample rate (Hz)
    virtual unsigned int GetChannelNum() = 0;// Channels (1=mono, 2=stereo)
    virtual unsigned long long GetTimeStamp() = 0;
};
```